# Canvas API or Raw Data Pipe: choosing how to receive a screen share in the Zoom Video SDK

Anthropic's knowledge-work-plugins repository on GitHub contains a partner-built Zoom plugin for Claude, meant for planning, building and debugging Zoom integrations. Among its files is a Windows guide to screen share subscription with C++ code for two approaches. The following questions lead to one of them.

**Is the stream video or a share?** These are separate paths. Video is reached through `user->GetVideoCanvas()`, subscribed to in `onUserVideoStatusChanged`, and centred on `IZoomVideoSDKUser*`. A screen share is reached through the `IZoomVideoSDKShareAction*` delivered by the callback, and the subscription happens in `onUserShareStatusChanged`.

**Does the app only need to show the shared screen?** Then use the Canvas API, which the guide recommends. The SDK renders the share directly to the app's window handle (`HWND`). In the call below, `shareCanvas` is the share's canvas and `shareWindow_` is that handle:

```cpp
ZoomVideoSDKErrors ret = shareCanvas->subscribeWithView(
    shareWindow_,
    ZoomVideoSDKVideoAspect_Original  // Show full content, letterbox if needed
);
```

The second argument sets the aspect. With `ZoomVideoSDKVideoAspect_Original`, the full shared content is visible, letterboxed where that is needed.

**Must the app process the frames itself?** Then use the Raw Data Pipe, which the guide marks as advanced. The uses it names are recording, effects and computer vision.

| Need | Approach | Label in the guide |
|---|---|---|
| SDK draws the share in a window | Canvas API | Recommended |
| App handles the shared screen frames | Raw Data Pipe | Advanced |